After an acquisition, a furniture retailer ended up with one product-description writer on Microsoft Foundry and another on Google Cloud. Editors keep correcting the same things in both, such as tone and how dimensions are written, and the corrections vanish when a conversation ends.

Applying lessons from past feedback to new tasks is a use case of Claude's memory tool, which keeps files that persist between sessions. The tool is available on Microsoft Foundry and on both forms of Claude Models on Google Cloud, the Anthropic-managed one and the Google-managed one. On all three, access is through the Messages API and covers all models, so it doesn't matter which Google Cloud form the retailer inherited.

The developer enables the `memory` tool in each writer. The retailer's application then runs the file operations Claude requests under `/memories` and answers each one in a `tool_result` block.